**Our marketing people have built lots of decks and designs in Claude Desktop on our cloud provider. Anything I should do about those before moving everybody to Claude Enterprise?**

Yes: have them export the designs and decks they need first. The migration doesn't bring over designs, slide decks, or design systems that users added on their computers. These items stay on the computer, in the application-data directory of Claude (third-party), the Claude Desktop app on your cloud provider. The export step applies when you choose to move everyone to Claude Enterprise, and it should come before the move.